# Decision guide for administrators rolling out Claude Code and Claude Tag

Each question below maps to an addition in the Claude Code 2.1.359 release (January 5, 2027).

**Do you want only some people to use Claude in Slack from the start?** Use the "Who can tag Claude" choice. Claude Tag, which puts Claude in Slack, added it to the launch step of setup so that Owners can limit who can use Claude before it goes live.

**Will Slack users have to type every reply to Claude's questions?** Not always. Claude Tag added answer buttons to some of Claude's questions. A person picks an answer, or chooses Other, after which Claude asks what they would like instead.

**Do you need to know what is driving Code Review spending?** Open the Code Review analytics page. Its cost card gained a chart of billed cost per day, split by what started each review.

**Does your Claude apps gateway send traffic to Amazon Bedrock?** Read the gateway's startup output. A warning was added for when `AWS_USE_FIPS_ENDPOINT=true` is set and a Bedrock upstream has no `base_url`.

**Are you onboarding VS Code users on Bedrock, Vertex, Foundry or a gateway?** Point them to the Learn Claude Code checklist, which the VS Code extension added on Bedrock, Vertex, Foundry and gateways. The extension also added Quote and Side question for text selected in the Bookmarks panel, which is worth a line in onboarding notes.